How much output room should a request leave for an automatic conversation summary on `claude-opus-5-6`? Claude Opus 5.6 produces long summaries, so the answer is no less than 16,000 tokens. Running at `xhigh` or `max` effort raises that to 64,000 or more, with streaming turned on for the response. The value goes in `max_tokens`, and the guidance applies to threshold compaction, the Claude Messages API beta that summarizes older context at a token threshold.